Name a team, describe the problem, contain it for the interim, identify the root cause, choose corrective actions, implement and verify them, prevent recurrence, and finally close and recognize: these eight steps, numbered D1 through D8 in that order, make up the 8D format. The Claude for Manufacturing plugin, published in Anthropic's claude-plugins-official repository, drafts 8Ds through its root-cause-capa skill.